**Putting video on the page with the Zoom Video SDK for Web**

To show video in a custom Zoom Video SDK session in the browser, an app obtains a VideoPlayer element from the SDK and adds it to the DOM itself. Code that relies on `renderVideo()` for this job is calling a deprecated method, according to the video-sdk/web skill of the Zoom plugin in Anthropic's knowledge-work-plugins repository. The method that hands back the VideoPlayer element, and the one that the skill recommends in its place, is `attachVideo()`.